**Will usage numbers move after switching to Claude Sonnet 5.6?**

They can, for two separate reasons. First, the tokens that the API adds for a system prompt and tools may differ, so run a handful of whole requests and compare usage regardless of the previous model. Second, teams leaving Claude Haiku 4.5 or Claude Sonnet 4, 4.5 or 4.6 will see roughly 30 percent more tokens for the same text, depending on what it contains, and should revisit cost estimates and `max_tokens`. That second effect comes from the tokenizer, which doesn't change when the old model is Claude Haiku 5.5, Claude Sonnet 5 or Claude Sonnet 5.5.